Three of the DNA orders that a graduate student placed for her designed binders came back refused by the supplier as too difficult to make. She wants to catch such problems before the next order.

Gene synthesis vendors run complexity screens that reject sequences on a few features, and the Binder Gauntlet skill (in the anthropics/life-sciences GitHub repository) checks those features in advance. For a codon-optimised coding sequence, its developability checks have Claude report three things:

- GC %, aiming for 40–60 %.
- The longest homopolymer, meaning a run of one repeated base, flagged at ≥ 8.
- Direct or inverted repeats of ≥ 12 bp.

The check applies to the coding DNA after codon optimisation, so the student needs that nucleotide sequence in hand. The report then shows her which constructs carry features that vendors reject.